A freelance consultant keeps running into the same worry when he works on a client's Vaadin project with Claude: he wants answers about components and methods to come from up-to-date documentation, and he would like to look up an API without leaving the conversation. The Vaadin Skills plugin in the Claude marketplace addresses this by including the hosted Vaadin MCP server. In the plugin's list of contents it appears as "Vaadin", and it connects to mcp.vaadin.com. The server's purpose is to supply current Vaadin documentation and API lookup. Because it is hosted and comes as part of Vaadin Skills, he gets it by adding the plugin to Claude, together with the plugin's skills for building Vaadin 25 applications with Java/Flow.